Every time Kwame drafts a museum exhibit plan with Claude, he pastes the result into another program for his curators. They change things there, and Claude can't see any of it when he comes back with a follow-up question.

Anthropic named this problem as the background to launching Claude Whiteboards, Claude Sheets, and Claude Data on November 10, 2026, the first two in beta. In its words, working with Claude on a project "often meant moving the output over to another tool or program, where Claude didn’t have live access to follow progress and changes."

Now documents, boards, sheets, and dashboards can stay in Claude, with access for the team to continue editing together. Kwame's curators can make their changes where the work was created. When the plan is ready, the outputs can be brought directly into tools from Anthropic's partners and the work can continue there.